A maintainer of Anthropic's PHP client library keeps explaining the same hand-written-code mistake in review comments and wants to record it once, somewhere reviewers will see it. The place is REVIEW.md in the anthropics/anthropic-sdk-php GitHub repository. That file holds the code review instructions for the Anthropic SDK for PHP. It lists issues to report as "Important", alongside functional bugs, and issues not to report.

Where she puts the new rule matters. A generator writes most of REVIEW.md. Rules for reviewing the repository's hand-written code go under the heading "This repository's own rules", which has its own list of things to report and things to leave alone. Her rule belongs there. If she wanted to alter wording anywhere else in the file, that change would belong in the generator rather than in REVIEW.md itself.